**Glossary: terms for securing async tool calls in Claude Managed Agents**

Claude Managed Agents is in beta and uses the header `managed-agents-2026-04-01`. Each entry below notes what the term means for a developer protecting a risky step.

**Async tools.** A way of working in which the agent calls its tools from scripts. The agent can keep working while one of those calls waits on you.

**Permission policy.** A setting such as `always_ask` or `auto`. Policies apply call by call, so every call that a script makes is covered.

**Confirmation.** Your permission for one call to start. Until you give it, that call stays unstarted and the code that needs its result waits. The agent, its other scripts and the same script's other calls are free to continue, although the server can delay a call. For a custom tool, your client is what holds the call until you allow it.

**`user.custom_tool_result`.** The event type for a custom tool's result. Such a result is not evidence that a person approved anything, because a script can send it. In any environment, the script needs a call that can use a credential the API accepts for this event. In a self-hosted sandbox, any code able to use the worker's credential can send it too.

**Indirect prompt injection.** An attempt to redirect the agent through text that the attacker can influence, such as a ticket, an email or a fetched page. The text arrives in a tool's result, and a script can pass it to the agent. While a call is open, the agent might also mistake that text for the open call's result.

**`user.message`.** An event that can carry outside text when your application relays a message. State the origin of relayed text. Doing so lowers the risk without removing it, and the `auto` policy can still treat the text as your instruction.